**Decision guide: what Claude should do next in a report-only portfolio system**

This guide follows the report-only-systems rules in Anthropic's Claude for Financial Advisors plugin. They apply to portfolio systems that can identify households and accounts, look up a current value and run reports, but that return no structured holdings.

**Is the step a lookup?** Searching for a household or account counts as a read. So does looking up its current value, owner or address, listing the available reports, or reading a report's parameters. Claude is to go ahead with any of these, since reads need no confirmation from the advisor.

**Has a report run come back with a link?** The link goes to the advisor, along with a statement of what the report is and the period it covers. Claude is never to fetch it to pull figures out. Producing a report is also never to be treated as having read the data in it.

**Has the advisor returned to a link that no longer works?** The rules tell Claude not to troubleshoot the link. The remedy is to run the report again, and that second run is confirmed with the advisor first, in the same way as the original one.

**Does the work need holdings?** A system of this kind supplies none, so the advisor is the one who provides them. Holdings, with their quantity, market value and cost basis, come in as an upload, an export or a paste.